**We send some really big prompts. Is a request that fits on the Claude API guaranteed to fit on Claude Models on Google Cloud (Anthropic managed)?**

That isn't guaranteed. Request size is where the two differ: Messages requests and Token Counting requests have a lower size limit on Claude Models on Google Cloud (Anthropic managed) than on the Claude API. Look up the figure under "Request size limits" in the API overview and compare it with your largest payloads before you migrate.

The format of those prompts doesn't change. You send the same request body and receive the same response, streaming behaves the same way, and the `anthropic-version` and `anthropic-beta` headers work as they do on the Claude API. Apart from size, the differences are in how a request is addressed and authenticated: the base URL, a Google bearer token, and the workspace ID in the URL.